**When to use a report with chat and session tags**

A Usage and Cost Analytics API report with chat and session tags (labels on chats, Claude Code sessions and Cowork sessions outside claude.ai projects) suits two situations. The first is charging costs back to departments or clients when part of their work isn't in a project. The second is finding out who has usage that isn't assigned to a department. When only project tags should count, a report by project tag is the one to use. Reports with chat and session tags are in beta for eligible Claude Enterprise organizations.